`schema_enforcement_failed` comes with two instructions: discard the output, and run no tools. It is one of the values of `stop_reason`, the field in which the Claude API reports why generation ended, and it means that the output never matched the schema the developer supplied. A Python guard placed ahead of any tool execution can look like this:

```python
def should_discard(response) -> bool:
    # True means: drop the output and execute no tools
    return response.stop_reason == "schema_enforcement_failed"
```